Seconds matter to a sports-commentary ticker on the Claude API, but its publisher has capped what each update may cost. The developer wonders whether the paid speed option belongs in the tests. In a measured latency search, fast mode becomes a fourth axis beside model, effort and thinking in three cases. The cost limit per task admits it, the user asked what it buys, or it is paired with savings, such as a smaller model, that could keep total cost per task within the limit. With a tight cap and no such question from the publisher, the developer looks for a pairing. If none is promising, the options table lists fast mode as "not tried: above your cost limit", with its price taken from the Fast Mode documentation.